**Q: Which OAuth scopes cover basic create/read/update/delete on Zoom Phone sites?**

The Zoom plugin in Anthropic's `knowledge-work-plugins` repository keeps a granular OAuth scopes reference, which maps Zoom API endpoints to scope strings. For phone sites it gives five base names:

| Endpoint | Scope base |
|---|---|
| Create a phone site | `phone:write:site` |
| Get phone site details | `phone:read:site` |
| Update phone site details | `phone:update:site` |
| Delete a phone site | `phone:delete:site` |
| List phone sites | `phone:read:list_sites` |

None of these is listed on its own. Each takes an `:admin` or `:master` suffix, so listing sites uses `phone:read:list_sites:admin` or `phone:read:list_sites:master`, and creating one uses `phone:write:site:admin` or `phone:write:site:master`. Note that listing has its own resource name, `list_sites`, rather than `site`.